**We call Claude through `bedrock-runtime`. Can we request conversation summaries there, and how do we turn the beta on?**

Yes. On-demand compaction, in which a request with the `compaction` parameter returns a summary block, is in beta on Amazon Bedrock (`bedrock-runtime`) through the InvokeModel API. Send the beta, `compact-2026-09-04`, in the request body.

The supported models are:

- Claude Fable 5.2, Fable 5.1, Fable 5
- Claude Mythos 5.2, Mythos 5.1
- Claude Opus 5.6, Opus 5.5, Opus 5, Opus 4.8, Opus 4.7, Opus 4.6
- Claude Sonnet 5.6, Sonnet 5.5, Sonnet 5, Sonnet 4.6
- Claude Haiku 5.5

Claude Mythos 5 and Mythos Preview aren't on the `bedrock-runtime` list.